**Showing Claude solved image questions before the real one**

To let Claude see how earlier images should have been answered, write those answers into the conversation yourself. In the Messages API, pair a `user` turn (image block plus question) with an `assistant` turn whose text block states the right answer, repeat for each example, and end on a `user` turn with the image you care about and the identical question. This layout is few-shot prompting with images, as shown in the Claude Cookbook vision notebook of May 8, 2024, which warns that success is not guaranteed. Below, in Python, each `*_b64` variable holds a base64-encoded PNG.

```python
from anthropic import Anthropic

client = Anthropic()

def png(data):
    return {"type": "image", "source": {"type": "base64", "media_type": "image/png", "data": data}}

question = {"type": "text", "text": "What speed am I going?"}

message_list = [
    {"role": "user", "content": [png(img70_b64), question]},
    {"role": "assistant", "content": [{"type": "text", "text": "You are going 70 miles per hour."}]},
    {"role": "user", "content": [png(img100_b64), question]},
    {"role": "assistant", "content": [{"type": "text", "text": "You are going 100 miles per hour."}]},
    {"role": "user", "content": [png(img140_b64), question]},
]
response = client.messages.create(model="claude-opus-5-5", max_tokens=2048, messages=message_list)
```